Because summary quality often lacks a clear-cut, objective metric, a team testing Claude's summaries frequently does best by assembling several techniques and fitting the mix to its own summarization task. Such a mix can include automated metrics, regular expression checks, and criteria specific to the task. This tailored, combined method of evaluation is the one taken in "Summarization with Claude", a Claude Cookbook guide published on August 7, 2024.